**Reporting success and failure from an action**

When a one-click action in Anthropic's Email Agent Demo fails, the `action-creator` skill's template catches the error, logs it and returns a failure message:

```typescript
context.log(`Action failed: ${error}`, "error");
return { success: false, message: `Failed: ${error.message}` };
```

When it succeeds, the template shows a notification through `context.notify` and returns `success: true` with a `message`. It can add structured `data`, and `refreshInbox: true` refreshes the inbox afterward. Both paths live in a try-catch block inside the function declared as `export async function handler(params: Record<string, any>, context: ActionContext): Promise<ActionResult>`.